**Project-root `.claude/rules/` and CLAUDE.md for lasting rules**

The project-root `.claude/rules/` directory and the project-root CLAUDE.md are the two places to put a Claude Code rule that must stay in force across compaction, when the conversation gets summarized. A rule in `.claude/rules/` needs to omit `paths:` frontmatter to qualify. Claude Code reloads both unscoped rules and the root CLAUDE.md from disk after compacting.